# Four performance checklists compared

Anthropic's guide to CLAUDE.md files (November 25, 2025) includes an example Claude Code slash command, a saved prompt in a file called `performance-optimization.md`, that tells Claude what to look for when reviewing code for speed. Four of its checklists are set side by side below.

| Checklist | Problems the command tells Claude to check |
|---|---|
| Memory Management | Memory leaks or retained references; loading entire datasets when streaming is possible; excessive object instantiation in loops; large data structures kept in memory unnecessarily; missing garbage collection opportunities |
| Network & I/O | Excessive API calls (missing request batching); no response caching strategy; large payloads without compression; missing CDN usage for static assets; lack of connection reuse |
| Frontend Performance | Render-blocking JavaScript or CSS; missing code splitting or lazy loading; unoptimized images or assets; excessive DOM manipulations or reflows; missing virtualization for long lists; no debouncing or throttling on expensive operations |
| Caching | Missing HTTP caching headers; no application-level caching layer; absence of memoization for pure functions; static assets without cache busting |

The lists differ in length. Frontend performance has six items, memory management and network and I/O have five each, and caching has four.

Some themes cross from one list to another. Caching has a heading of its own, yet the lack of a response caching strategy is filed under network and I/O. Assets appear three times: the network list asks whether static assets are served through a CDN, the caching list asks whether they have cache busting, and the frontend list asks whether images or assets are optimized. Size recurs as well, as entire datasets and large data structures in the memory list, uncompressed payloads in the network list, and long lists without virtualization in the frontend list.